**Reading how a turn ended in a Claude Code mod**

How long Claude spent on a prompt, what it finally said, how many tokens it used, and why it stopped are all available to a Claude Code mod once the turn is over. They come as `e.durationMs`, `e.answer`, `e.usage`, and `e.reason`, the last being `answer`, `aborted`, `refusal`, or `error`. Interrupted turns are reported too (`e.isAborted` is `true`), as are subagents' turns (`e.agentId` is set). Handle `turn.complete` to get them, as this JavaScript hook does.

```javascript
on('turn.complete', async ($, e, next) => {
  $.ui.log(e.reason + ' after ' + e.durationMs + ' ms')
  return next(e)
})
```